**Q: Timestamp format for groups in the Anthropic Terraform provider?**

They are RFC 3339 timestamps, delivered as strings. The `anthropic_beta_rbac_groups` data source in the Anthropic Terraform provider (`anthropics/anthropic`, public beta) gives every entry in its `items` list two time attributes. `created_at` records when the RBAC (role-based access control) Group was created, and `updated_at` records when the group was last updated. Both have the type String rather than Number, and both are read-only, so you can read them in your configuration but cannot set them through the data source.